Results on a stubborn problem have stopped improving, and a research scientist notices that every attempt, human or machine, refines the same idea. She asks whether a model can come at it from somewhere new. A customer quoted on Anthropic's Claude Platform page reported such a case with Claude Fable 5.1. On the customer's research suite, Fable 5.1 set new best scores. On one task it produced a novel solution "along a completely different axis than we'd seen from other models or from human researchers in the past," which took its results well above the previous plateau. The customer judged Fable 5.1 better at creative problem solving and at "getting that flash of insight you need to solve a difficult problem." The novel solution concerned a single task in the suite.